Dev joined a research team last week and keeps hearing colleagues say "just have one do it," "let it hand pieces off," or "make it a script." He wants to know what each phrase means in their Python code.

These map to three approaches in the Claude Agent SDK. A single agent is one agent that works through the task step by step. Subagents are workers that a lead agent spawns to handle delegated pieces. A dynamic workflow is a script that the runtime executes: Claude writes a JavaScript orchestration script, passes it to the `Workflow` tool, and the Claude Code runtime runs it in the background, spawning agents in parallel or in stages.

Dev can try the third approach once the project uses `claude-agent-sdk` 0.2.90 or later, since dynamic workflows require Claude Code v2.1.154 or later.